**Q: Does Claude prompt caching only work for system prompts? My requests are mostly tool definitions, images and tool output.**

It covers far more than the system prompt. Most blocks in a Messages API request are cacheable:

- Tool definitions in the `tools` array
- Content blocks in the `system` array
- Text blocks in `messages.content`, in user and assistant turns alike
- Images and documents in `messages.content`, in user turns
- Tool use and tool result blocks in `messages.content`, in both user and assistant turns

Your tool definitions, images and tool output therefore all qualify. Each kind can be cached automatically, using a single top-level `cache_control` field on the request, or explicitly, by putting `cache_control` on the block.